If you load a Claude Code plugin from a folder with `--plugin-dir` and want all of its eval cases to run, refer to it by the name in its `plugin.json` and add the `@inline` suffix. For a plugin called `my-plugin` kept in `./src`, the full command is:

```bash
claude --plugin-dir ./src plugin eval my-plugin@inline
```

That `name@inline` target of `claude plugin eval` works only on Claude Code v2.1.349 or later; `claude --version` shows which version you have.